**How to connect Claude to a remote MCP server with the MCP connector**

The MCP connector is a feature of the Anthropic API that links Claude to any remote Model Context Protocol (MCP) server without client code. Anthropic released it in public beta on May 22, 2025, alongside three other agent capabilities: the code execution tool, the Files API and prompt caching for up to one hour.

**What the developer does**

1. Choose a remote MCP server. Any remote server can be used, including those from Zapier and Asana.
2. Add that server's URL to the API request.

No client harness has to be written. Building one was a requirement before the connector existed, when developers handled MCP connections with their own harness. Now the Anthropic API takes care of connection management, tool discovery and error handling automatically.

**What happens after the request is sent**

Anthropic's announcement, which presented the connector together with Claude Opus 4 and Sonnet 4, lists what Claude does automatically when a request has MCP servers configured:

1. It connects to the specified MCP servers.
2. It retrieves the available tools.
3. It reasons about which tool to call and which arguments to pass.
4. It executes tool calls agentically until a sufficient result is achieved.
5. It manages authentication and error handling.
6. It returns the response with the integrated data.